Input validation and graceful error handling are the two practices that govern running a tool in Claude API tool use. The first applies before execution: the application always checks the inputs Claude supplied. The second applies when something goes wrong: the application returns an informative error message so that Claude can adapt. A `search_database` handler, for example, would inspect the query before searching and report a failed connection in clear words.